**Q: So MagicSchool's long game is replacing teachers with AI, right?**

No. Founder Adeel Khan says the opposite in Anthropic's case study: "AI will never replace a teacher. It's the teacher's expertise that makes a difference, and AI is the assistant." MagicSchool is committed to "human-in-the-loop" AI assistance, meaning that the educator stays involved while the AI assists. Its Claude-powered platform for K-12 schools handles administrative tasks, which frees educators to focus on meaningful interactions with students. The case study says this commitment is reflected in tools such as MagicSchool's spiral review tool for math and its writing feedback tool.